**A budget pause is an idle state, not a termination**

The stop reason `budget_reached` marks a Claude Managed Agents (beta) session whose list cost, its consumption priced at public list rates, has reached the session budget. The platform moves that session to idle status and sets `stop_reason` to `budget_reached`. Nothing is torn down: the session is not terminated, and its history and its sandbox are preserved just as they are for any other idle session.